# Review of a plugin release plan

A teammate drafted this plan for listing a plugin bundle in Anthropic's directory, the catalog of plugins and connectors that people browse inside Claude. A plugin bundle is a GitHub folder that packages skills, commands, agents, hooks and MCP server references.

```text
1. Leave our old Claude Console submission in place.
2. Submit the same repository and folder in the developer portal.
3. Repeat the submission for each Claude app.
4. For every release, file a new submission.
5. Expect checks only on the first version.
```

**Lines 1 and 2 conflict.** While the Console submission is neither withdrawn nor moved, the developer portal at claude.ai/directory/manage can refuse **Submit for review** for the same repository and folder. The message reads **Already submitted by another organization**. Resolve the Console submission first.

**Line 3 is unnecessary.** You submit one time. The listing then shows up in each Claude app that supports what the plugin contains, so the plugin's components determine its reach.

**Line 4 can go.** After the first submission, release as usual by merging to the tracked branch. The directory picks up each commit and scans it. Once that version is published, the directory serves it to the people who have the plugin.

**Line 5 is wrong.** Anthropic checks a submission before listing it and rechecks a plugin bundle with each new version. Automated validation and a security scan run on every version.

**One item is missing.** Add a step to read the Anthropic Software Directory Terms and the Software Directory Policy, since every listing is subject to both.